**Q: My validator expects every `oauth_client_id` to start with `clid_` and to match an app we registered. It rejects some `platform_oauth_connection_granted` records from the Claude Compliance API. Why?**

Both assumptions are too strict. On `platform_oauth_connection_granted`, which `GET /v1/compliance/activities` returns when a member approves an OAuth app's request to connect, `oauth_client_id` is the OAuth client ID of the app the connection was granted to. It takes one of two forms: a tagged ID (`clid_…`) or an untagged UUID.

A tagged `clid_…` ID may also belong to an app that another organization registered, so it won't necessarily match one of your own apps. Accept both formats and allow for client IDs from outside your organization.